**Q: Base URL for Zoom Video Management? And where's the OpenAPI spec?**

The Video Management reference file in the Zoom plugin for Claude (in Anthropic's knowledge-work-plugins repository) gives the base URL of the Zoom Video Management API as `https://api.zoom.us/v2`. It names the canonical OpenAPI JSON, the machine-readable description of the API's endpoints, as https://developers.zoom.us/api-hub/video-management/methods/endpoints.json.

The endpoint paths in the reference file are written relative to the base URL. Listing channels, for example, combines the base with the path `/video_management/channels`:

```
GET https://api.zoom.us/v2/video_management/channels
```

For authentication details, the same reference file points to a separate document, `authentication.md`.